**The "Cell actions" menu in Claude Docs tables**

"Cell actions" is what a screen reader announces for the Claude Docs menu that adds or deletes a table row or column. Shift+F10 in a cell opens it, with focus on the first item; Mac laptops use Fn+Shift+F10, and the Menu key does the same on Windows keyboards that have one. The Down and Up arrows move, Return (Enter on Windows) or Space chooses, and Escape or Tab goes back to the cell. After an insert from this menu, Cmd+Y (Ctrl+Y on Windows) inserts another row or column.